A pharmacologist at a university spinout has folders of material on a new compound and no plan for arranging it in a Phase 2 protocol.

When the intervention is a drug or biologic, the clinical-trial-protocol skill in Anthropic's healthcare plugin has Claude write a Drug Background as subsection C of Section 2.2, in five parts:

- C1. Drug Description: chemical, generic and trade names, drug class, a brief account of molecular structure, and formulation (active ingredients, excipients, dosage form, strengths)
- C2. Mechanism of Action: the biological target, whether the drug acts as agonist, antagonist or inhibitor, downstream cellular and tissue effects, and the link to the disease's pathophysiology described in subsection A
- C3. Pharmacology
- C4. Nonclinical Studies
- C5. Prior Clinical Experience

Her chemistry notes go to C1, her target studies to C2, her animal work to C4 and any human data to C5.